The `tabular-review` skill in Anthropic's claude-for-legal corporate-legal plugin describes itself as "the in-house option for anything it can handle" in bulk document review. Its advice on sequence is "run it first, hand off the residue." The residue, meaning whatever is left over after that run, goes to Luminance or Kira through the plugin's `ai-tool-handoff` skill.